A librarian, counselor, interventionist, instructional coach, specialist, or classroom teacher at a US K-12 school or district can use Claude at no cost until the free period ends on July 30, 2028. Other certificated staff qualify too. The educator must be verified, and it makes no difference whether they enroll alone or come in through an organization that their school or district set up for everyone. The offering that provides this access is called Claude for Teachers.